For the validation of plugin marketplaces, which is the check of whether a marketplace would synchronize into claude.ai, the Claude API's Plugin Marketplaces reference defines three object types. One carries "Error" in its name, and the other two carry "Warning", once in the singular and once in the plural:

```
PluginMarketplaceValidationPluginErrorObject
PluginMarketplaceValidationPluginWarning
PluginMarketplaceValidationPluginWarnings
```